**Troubleshooting managed connectors in Claude**

These entries cover Enterprise-managed auth on Team and Enterprise plans, where an admin authorizes a connector centrally. In the settings it appears as Managed authorization. Claude-issued auth, its identity source that needs no identity provider, is in beta.

**"Test connection" fails during Claude-issued setup.** Look at the connected service. The organization's issuer URL may be trusted in the wrong workspace, the tenant ID pasted into Claude may be incorrect, or the workspace may have no account with the email address of the admin running the test.

**One user sees a Connect prompt while colleagues don't.** Under Claude-issued auth a connector is normally already connected the first time someone needs it, with no sign-in page or consent screen. Matching is by email, so a user whose Claude email doesn't match an account in the service isn't connected automatically and gets the usual Connect prompt. Compare the two addresses. Before announcing a connector, ask two or three users to confirm it's connected and to run a real request.

**Members are asked to sign in individually although Managed authorization is on.** Browser sign-in and Managed authorization can both be on for the same connector. Claude then tries Managed authorization first and prompts for an individual sign-in if that fails. The fallback keeps members from being locked out while an identity provider issue gets resolved.

**You want to stop using Claude-issued auth for a connector.** Open that connector's Managed authorization settings and choose "Disable." From then on, users connect to the service themselves.